**Q: Which Bash version will my agent's shell commands get if a MacBook is the worker host for a Claude Managed Agents self-hosted sandbox?**

Bash 3.2. On macOS, the bash tool of the `ant` worker (started with `ant beta:worker poll`) runs the system shell at `/bin/bash`. Installing a newer Bash through Homebrew has no effect on this, and the tool keeps using the system 3.2 binary. Any scripts you expect the agent to run through that tool should therefore work on 3.2.

A second macOS condition concerns memory stores, which the worker downloads when it claims a session. You have to prepare the macOS host before using them. Self-hosted sandboxes are a beta feature, under the header `managed-agents-2026-04-01`.